**Q: What's this about Claude plugins connecting on their own when you log in?**

Anthropic's Claude changelog announced it as a beta on November 3, 2026. On eligible plans, a plugin that an admin has set up connects automatically for members whose email matches, at the moment they log in to Claude. Those members see no sign-in page and are not asked to authorize the plugin again. One condition applies: the plugin's MCP server has to accept Claude as a trusted issuer. If the server doesn't, the automatic connection does not happen for that plugin.